Rafael, a data engineer, has a Python agent rewriting pipeline code. If his validation check fails partway through, he wants the files restored on the spot, while messages are still arriving.

File checkpointing in the Python Claude Agent SDK allows a rewind during the stream. He enables it on a `ClaudeSDKClient`, auto-accepts edits with `acceptEdits`, and sets `replay-user-messages`, which is required to receive checkpoint UUIDs (the IDs of prompts that start a turn). Inside the response loop he calls `rewind_files()` and breaks.

```python
options = ClaudeAgentOptions(
    enable_file_checkpointing=True,
    permission_mode="acceptEdits",
    extra_args={"replay-user-messages": None},
)
safe_checkpoint = None

async with ClaudeSDKClient(options) as client:
    await client.query("Refactor the authentication module")
    async for message in client.receive_response():
        if (
            isinstance(message, UserMessage)
            and message.uuid
            and message.tool_use_result is None
            and message.parent_tool_use_id is None
        ):
            safe_checkpoint = message.uuid

        if your_revert_condition and safe_checkpoint:
            await client.rewind_files(safe_checkpoint)
            break
```

`your_revert_condition` is undefined, and his validation check replaces it.